**Decision guide: enabling "Enforce SSO for Claude.ai" on a Claude for Education account**

A university administrator deciding whether to enforce single sign-on (SSO) on Claude for Education needs to consider people who already hold Claude Free, Pro, or Team accounts registered with their university email. The effect on each person depends on whether the university has added them to its SSO application, which gives two categories of existing user.

| Existing user with a university email | "Enforce SSO for Claude.ai" | Access to the existing Free/Pro/Team account |
|---|---|---|
| Added to the SSO application | SSO enforced | Access is maintained |
| Not added to the SSO application | Not enabled | Still available through "Continue with email" |
| Not added to the SSO application | Enabled | Lost |

**If every affected person is in the SSO application,** enforcement leaves their earlier accounts available to them.

**If some people are outside the SSO application and the setting stays off,** they go on using "Continue with email" to reach their Free, Pro, or Team accounts.

**If some people are outside the SSO application and the setting is turned on,** they are shut out of those accounts. Nothing is deleted, but the accounts become unreachable since these users have no way to log in via SSO.

This choice belongs with the reading that administrators should do before setting up the account: the Help Center's considerations for enabling SSO and JIT/SCIM provisioning, the instructions for setting up SSO, and the instructions for setting up JIT or SCIM provisioning.